**Moving a multi-minute shell job out of bash**

A build that takes several minutes leaves an agent silent when Claude starts it with the bash tool, because the application can't acknowledge that call early and report the outcome afterward. The fix on the Claude API is to define your own tool for the job, for instance one named `run_build`. As a custom tool on a model that supports async tools, its calls can receive a running result and then a late result. The same advice covers slow commands run through other Anthropic-schema client tools.